`refusal` is the `stop_reason` value returned when Claude declines a structured outputs request for safety reasons. Claude's safety and helpfulness properties stay in place on supported models such as `claude-opus-5-6` when a JSON schema is attached. The response arrives with status code 200, and the tokens generated are billed. Its content might not fit the schema, because the refusal message takes precedence over schema constraints. In Python, with `response` from `client.messages.create`:

```python
if response.stop_reason == "refusal":
    print("Claude refused. The output might not match the schema.")
```